**I want a report of accepted risks that were saved without any justification. Can I filter the Compliance API's Security posture results on `comment == null`?**

That filter would match every attestation. The endpoint returns no attestation comments at all, including ones that are visible on the Security posture page. Every `comment` comes back `null`, and the top-level `comments_status` field is either `not_enabled` or `not_permitted`.

A `null` comment alongside `not_enabled` therefore says nothing about whether someone wrote a comment; it means only that this endpoint doesn't return comments for the organization. With `not_permitted`, the key holds neither `read:compliance_user_data` nor `read:org_audit`. In neither case can your report conclude from this response that a justification is missing.